**The `tools` argument in the tool search sample code**

The `tools` argument in the Python sample of the Claude Cookbook recipe "Tool search with embeddings" (November 24, 2025) carries the entire tool library plus the search tool on every request:

```python
tools=TOOL_LIBRARY + [TOOL_SEARCH_DEFINITION]
```

`TOOL_LIBRARY` is the list of searchable tools, and `TOOL_SEARCH_DEFINITION` is the definition of `tool_search`, the meta-tool that finds them. This differs from the recipe's written explanation, which says that Claude starts with only `tool_search` available. Readers adapting the code should take the line above as what is actually sent to `messages.create`.